**monday.com AI Connector: beyond day-to-day work management**

The monday.com AI Connector does more than day-to-day work management, according to its Claude marketplace listing. Four further abilities are named. Agents can answer questions using monday.com's official knowledge base. They can plan and build automations and multi-step workflows. They can run reusable code actions and save them. Finally, they can configure other monday.com agents.